**What a Skills request needs besides the Skill itself**

To produce a presentation or spreadsheet with an Agent Skill, Claude runs the Skill's code. A Messages API request that lists Skills under `container` therefore needs a way to run code and a model able to use it. Both conditions refer to the code execution tool: switch it on in `tools`, and choose a `model` that supports it. These Python SDK arguments meet both conditions with `claude-opus-5-6`:

```python
model="claude-opus-5-6",
container={
    "skills": [{"type": "anthropic", "skill_id": "pptx", "version": "latest"}]
},
tools=[{"type": "code_execution_20260521", "name": "code_execution"}],
```